**Adding a geography for just one session breaks the team**

Take a Claude Managed Agents (beta) coordinator and two roster agents, none with an inference geography set. The configuration saved fine. A developer then creates a session that pins a geography on the coordinator for this session alone and receives a 400 validation error: the pins are no longer all unset, and they don't all match either. Changing a shared pin to a different value on the coordinator fails the same way. The trigger is a `model` override in `sessions.create()` that changes `model.inference_geo`.